A `fallbacks` entry, which describes one model to try after a refusal in the Claude API's server-side fallback beta, accepts `model`, `max_tokens`, `output_config`, `speed` and `thinking`. Anything else can be set only by the request and must be removed from the entry, or this 400 error results:

```text
fallbacks.{index}: '{field}' is not a supported field. Supported: model, max_tokens, output_config, speed, thinking.
```

Within an entry's `thinking`, the type `between_tools` is also refused. Put it on the top-level `thinking`, or choose another type for the entry.